**Q: Our organization has a pile of workspaces and I can't remember which one holds the App Attest integration I need to kill. Must I check them one by one?**

There's no need. The Claude Console's App integrations page (`platform.claude.com/keys/app-integrations`) lists the integrations from every workspace in your organization. The **Workspace** column shows where each one belongs, and the **Workspace** filter narrows the list to a single workspace.

When you've found the row, open the **More actions** menu (three dots) at its end, select **Revoke**, and confirm. Check the row first: revoking is permanent, covers every bundle ID in the integration, revokes its outstanding Claude API tokens, and stops devices from requesting new ones.